A manufacturer's IT team builds an inventory report of what Claude can use in Slack. The organization uses a customer-managed encryption key (CMEK). The report only reads data, yet fetching a plugin list fails with `403` and no error code.

This can happen in the Claude Tag API, a beta offered only to Claude Enterprise organizations. For an organization with CMEK, any request touching a Claude Tag Bundle's repositories, plugins, credentials or domain entries can be refused with `403`. Reads are included, so a read-only report isn't exempt.

The next step is to ask the Anthropic account team which restrictions on Bundle changes apply to the organization. It is also worth ruling out the other cause of a `403` without a code, which is sending the request from a Claude sandbox with restricted network access.